The check run from Claude's pull request review lists each finding with a severity (Important or Nit), a file and line, and a description of the issue. One example finding, for a claim status panel in an insurer's portal, is rated Important at `portal/src/claims/StatusPanel.tsx:22`: the panel fetches on every render, while the implementation plan `plan.md` says it must cache because the backend system claims-core allows 50 requests a second. The compliance pass produces that finding because it reads the committed `plan.md`.